**Q: In what order would you build up a multi-agent research system on Claude Managed Agents? I tend to over-engineer on day one.**

Take two steps, in sequence. In Claude Managed Agents (beta), a coordinator agent delegates to the agents on its roster, the list inside its `multiagent` block. Begin with a roster whose only entry is `{"type": "self"}`, so the coordinator hands independent sub-tasks to copies of itself. Then create a second agent on a cheaper model, such as Claude Haiku 5.5, and move the reading-heavy work to it.

In Python, the roster changes like this, where `worker` is that second agent:

```python
"predefined_agents": [{"type": "self"}]             # first
"predefined_agents": [worker.id, {"type": "self"}]  # second
```

Both steps assume work that splits into independent pieces, or reading that would fill one context.